**What to offer once outreach is out**

Replies arriving, responses needing a quick catch, and a prospect list running out are three needs that follow an outreach run. Anthropic's small-business plugin has a skill for each: `crm-autopilot`, invoked by "update the CRM"; `speed-to-lead`, invoked by "leads are going cold"; and `lead-finder`, invoked by "find me customers." Claude suggests no more than three follow-ons and leaves out anything the owner turned down earlier in the same session. These handoffs close the outreach-composer skill's workflow.